**A plugin listing edit that teammates never received**

Felix maintains a linting plugin that his open-source community installs in Claude Code from a third-party marketplace, a catalog of installable plugins. He edited the plugin's entry in that marketplace and announced the fix. Existing users replied that nothing had changed for them.

Claude Code 2.1.340 (December 8, 2026) changed how plugins from third-party marketplaces pick up such edits: most edits to a plugin's marketplace listing reach users only with a new version or a reinstall. That gives Felix two routes. He can publish a new version of the plugin, or he can ask users to reinstall it.

The rule covers most listing edits, not all of them, and it was stated for third-party marketplaces. A user who wonders why an announced listing change is missing can try the reinstall.